MCP extensions, the optional additions that give the Model Context Protocol capabilities beyond its core, are always disabled by default. A developer must opt in explicitly before an extension is active. The rule does not relax as an extension matures: it holds at the Experimental stage, at the Beta stage and at the Stable stage alike, so even a Stable extension such as MCP Apps starts out turned off.